# Questions and answers on the scope of prospect-intake

**Does the prospect-intake skill write an investment proposal?**
No. In Anthropic's Claude for Financial Advisors plugin, prospect-intake is the intake step. The full proposal comes afterward as separate work, which the firm's analyst team builds from the skill's Analyst Handoff (output B).

**What exactly does it leave out?**
Three groups of work are out of scope. The first is any proposed allocation, fee schedule or expected-outcomes modeling, which belong to the analysts' proposal. The second is transition/ACAT paperwork. The third is performance projections or return assumptions.

**What does the prospect get in the meantime?**
Two documents are prospect-facing: the Prospect Summary (output A) and the What-to-Expect Memo (output C). The memo is a short, friendly note built on `templates/what-to-expect-template.md`.

**How is the memo organized?**
Its first section, What We Received, covers the files and accounts reviewed. The second, What Happens Next, tells the prospect that the full proposal is being prepared from this intake. The third is titled "Who You'll Hear From, and When".

**Are these documents reviewed before they are handed over?**
Yes. Step 4 of the skill runs /compliance, the plugin's compliance review, on both A and C. The skill's reasoning is that documents for a prospect come under the same marketing/antifraud rules as communications with clients.

**Why doesn't the Analyst Handoff get the same review?**
It isn't prospect-facing. The handoff stays internal, for the analyst team, so the skill does not send it through /compliance.